Inside a note-taking app sits a hand-written router. English notes go to Claude Haiku 5.5 for tagging, and anything in German or Indonesian is diverted to a different model, because the original developer believed that only certain models could handle other languages.

The belief is mistaken. Multilingual support is available on every Claude model and is not reserved for one model or tier, so Claude Haiku 5.5 can tag German and Indonesian notes too. On the zero-shot Global-MMLU benchmark, measured with adaptive thinking at the `max` effort level, Claude Haiku 5.5 scores 97.4% of its own English result in German and 97.1% in Indonesian.

Availability on all models does not mean identical quality in all languages, because performance varies by language. The developer can send every note to the same model and should test the tagging in German and Indonesian before deleting the router.